**Q: Where do I start with automating Claude Code, and what controls what it's allowed to do? I figured sandboxing was always on.**

For automation, the pieces to know are the `.claude/skills/` directory, the `.claude/agents/` directory and the `--agent` flag. You can build your own skill by adding a `SKILL.md` file under `.claude/skills/<name>/`. For permissions, the key tools are `/permissions`, auto mode and `/sandbox`.

Your assumption about sandboxing is mistaken: it is off by default, and your organization's policy may disable it. If a command or flag comes back as "not available," your admin has likely not enabled it for your workspace. `/help` shows what your current session offers.